The Canary Data listing on the Claude marketplace carries the tagline "Perform world-class investment analysis". Beyond the tagline, the listing makes a claim about compatibility: it says Canary "plays well with other financial MCPs", meaning other financial integrations of the MCP type, and that combining them makes Claude into a world-class investment analyst. Both statements are the listing's own description of the plugin.